Two shapes are valid for `checkout` on a Claude Managed Agents (beta) `github_repository` resource. `{type: "branch", name: "..."}` selects a branch by name, and `{type: "commit", sha: "..."}` selects a commit by its SHA. The field can be omitted, and then the repository's default branch is used. A Python entry targeting a branch:

```python
{
    "type": "github_repository",
    "url": "https://github.com/owner/repo",
    "authorization_token": os.environ["GITHUB_TOKEN"],
    "checkout": {"type": "branch", "name": "develop"},
}
```